**I answered the very last pending call, and the thread went idle with `retries_exhausted` while a script was clearly unfinished. How can both be true?**

An error that comes as a thread starts to run again produces that combination. In Claude Managed Agents (beta) with async tools, the agent's scripts make its tool calls, and an `exhausted` error is a `session.error` whose `retry_status` type is `exhausted`. When such an error comes from outside a model request just after you answer the last call that waits on you, the idle event has `retries_exhausted` even though scripts are open. The same holds after the server resumes its work on a `running` thread. Those scripts don't last: the server ends all of them when the thread next runs.